Because the publisher is the one who acts on flags after review, Claude is told to leave a limited partner (LP) statement unedited when tying it out to the fund's NAV (net asset value) pack. What Claude returns is a list of flags, a pass or fail result on every line, and its recomputed values placed next to the values on the statement. This output and the no-edit rule are defined by `nav-tieout`, a skill in the statement-auditor agent plugin of Anthropic's anthropics/financial-services repository.